# Questions and answers about server tools in the Claude API

**Does my application execute a server tool?**
No. Claude runs a server tool internally and works the results straight into its response, with no further interaction from the user. Client tools differ: your code executes them and answers each `tool_use` block with a `tool_result` block.

**What do I send when web search fails?**
You send no `is_error` result, because that flag is for client tools. If a server tool runs into a problem, such as a network issue during a web search, the API places the error inside that tool's own result block. Most of the time Claude then tries another approach or explains the situation to the user.

**Is a server tool call always finished within one response?**
Not always. One response can hold a client `tool_use` block next to a `server_tool_use` block that lacks a result block. The server call is still incomplete at that point, and a later response delivers its result.

**How do I continue from such a mixed response?**
Run the client tools, then send a `user` message made up of their `tool_result` blocks and nothing else. Leave the `tools` array as it was.

```json
{
  "role": "user",
  "content": [
    {
      "type": "tool_result",
      "tool_use_id": "toolu_01A09q90qw90lq917835lq9",
      "content": "15 degrees"
    }
  ]
}
```

If Claude called the server tool directly, the API executes it while handling this request, and its result block opens the next response.

**Can I append a sentence after those results?**
Not while a server tool is unresolved. Trailing text ends the turn early, and for a directly called server tool the request fails with a 400 error naming that tool.